**Q: I'm building a plugin marketplace for the first time. Can I find out whether claude.ai will accept it before I actually hook it up?**

The beta Claude API has two validation endpoints for this. Each one checks whether a plugin marketplace would synchronize into claude.ai, and neither connects the marketplace nor stores it. The choice depends on where the marketplace lives:

```
POST /v1/organizations/plugin_marketplaces/validate_repository
POST /v1/organizations/plugin_marketplaces/validate_archive
```

Use `validate_repository` (Validate Plugin Marketplace Repository) when the marketplace is held in a public GitHub repository. Use `validate_archive` (Validate Plugin Marketplace Archive) when you upload the marketplace as a `.zip` of the marketplace directory.